An IT lead at a university, Jonas, is about to create a credential for a reporting script that checks which directory integrations staff have asked for. He is unsure what kind of key and which permission the script needs.

The script will call the Get Connector Request endpoint of the Claude API, `GET /v1/organizations/connector_requests/{directory_connector_id}`, which accepts these credentials:

- an Admin API key with the `read:connectors` scope,
- an Admin API key with the `read:org_audit` scope,
- a Compliance Access Key with the `read:compliance_org_data` scope.

The third option carries a condition: `read:compliance_org_data` is accepted only while the Compliance API is enabled. An Admin API key with `read:connectors` meets Jonas's need without depending on that setting. Each call also needs the header `anthropic-beta: ce-connectors-2026-09-16`. The endpoint is part of the beta Connectors API, limited to Claude Enterprise organizations.